Import as my own is the choice you make in Claude Desktop, connected to Claude for Government, when you import a zip export that you made yourself onto a new computer. It brings your conversations along, together with their files and Claude's memory. If your organization allows them, three more kinds of items come too: skills you saved, plugins you uploaded, and scheduled tasks. These arrive turned off. A skill teaches Claude one task your way, and a plugin packages skills and commands.